The dashboard for a code-review bot shows fewer declined reviews than engineers report. The bot runs on Claude Managed Agents, and its Python handler counts a decline only when `stop_reason.type` is `refusal`.

That check covers one of two signals. A refusal, meaning a safety classifier declined the request, ends the turn and is reported by the `session.status_idle` event. The turn counts as refused when `stop_reason.type` or `stop_details.type` is `refusal`, and either one can be the only sign. Switching the handler to `stop_details.type` alone would leave a similar gap, so it has to test both:

```python
def turn_was_refused(idle_event: dict) -> bool:
    stop_reason = idle_event.get("stop_reason") or {}
    stop_details = idle_event.get("stop_details") or {}
    return (
        stop_reason.get("type") == "refusal"
        or stop_details.get("type") == "refusal"
    )
```

Here `idle_event` is the event parsed from JSON. The `or {}` guard matters because `stop_details` is `null` on every turn that wasn't refused.